**Rolling Claude out to forty mailboxes at once**

An IT administrator at a private equity firm has been emailing install instructions to associates one by one. She would rather push the tool centrally and spare everyone a permission prompt.

Organization admins can deploy Claude for Outlook, the add-in that brings Claude into the Outlook inbox and calendar, through the Microsoft 365 Admin Center:

1. At https://admin.microsoft.com, go to Settings, then Integrated apps.
2. Search for "Claude for Outlook" in Microsoft AppSource.
3. Deploy the add-in to the organization or to specific people.
4. Grant Microsoft Graph admin consent so users are not prompted individually.

Deployment fails if her admin role is activated through Microsoft Entra Privileged Identity Management, so she needs an account with the role permanently active. The add-in requires Exchange Online through Microsoft 365, and on-premises Exchange mailboxes are not supported.